A Google service account has two identifiers worth pinning when it federates into the Claude API: an address people can read and a numeric ID that is never given out again. The gcloud CLI prints the number; swap in the address of the account your workload runs as:

```bash
gcloud iam service-accounts describe inference-worker@my-project.iam.gserviceaccount.com --format='value(uniqueId)'
```

In the Google identity token, the address arrives as the `email` claim and the number as the `sub` claim. Put both in the Anthropic federation rule used for Workload Identity Federation.